**I tried pulling `BetaComputerKeyInput` from the same module as the toolset class. Wrong place?**

Yes, the input types live elsewhere. A TypeScript driver for the beta computer toolset uses two modules. `@anthropic-ai/sdk/helpers/beta/toolsets` has the base class, `ToolError`, the options and context types, and the result types. `@anthropic-ai/sdk/resources/beta` has the input types.

```typescript
import {
  BetaAbstractComputerToolset20260801,
  ToolError,
  type BetaComputerCursorPositionResult,
  type BetaComputerToolsetOptions,
  type BetaScreenshotResult,
  type BetaToolsetCallContext
} from "@anthropic-ai/sdk/helpers/beta/toolsets";
import type {
  BetaComputerCursorPositionInput,
  BetaComputerKeyInput,
  BetaComputerLeftClickInput,
  BetaComputerScreenshotInput,
  BetaComputerTypeInput
} from "@anthropic-ai/sdk/resources/beta";
```

The Python SDK splits things too. Input types such as `BetaComputerKeyInput` come from `anthropic.types.beta`, and `ToolError` comes from `anthropic.tools`.